Rule R2 of the `k12-lesson-differentiation` skill says that all learning components, the sub-skills of a standard, must appear across all tiers of a lesson (below, at and above proficiency level). To check a math lesson against R2, Claude can pull up to 5 sub-skill descriptions from the Learning Commons Knowledge Graph. The skill marks this lookup as optional and aims it at the teacher plan. The call, given the resolved standard's identifier, is:

```
find_learning_components_from_standard(caseIdentifierUUID)
```